An NLP developer at a publishing group fine-tunes a language model with a script built on TRL's SFTTrainer. Management now wants the training to run in a federated setup, and she has to work out how to get there from the code she already has.

The NVIDIA FLARE plugin for Claude includes a skill for this starting point, `nvflare-convert-huggingface`. It takes existing training code written with the Hugging Face Transformers Trainer or the TRL SFTTrainer and converts it into a federated job for NVFLARE (NVIDIA FLARE). Her script uses one of those two trainers, so it qualifies.

The skill's description names three elements of the conversion. The first is this call:

```python
flare.patch(trainer)
```

The other two are local validation and job export. Code written in PyTorch Lightning or plain PyTorch has its own conversion skills in the same plugin.